The Anthropic Software Directory Policy requires a privacy policy link from developers of Software (MCP servers, Skill folders, plugins, apps, and similar items for Claude) that collects user data or connects to a remote service. The link must be clear and accessible, and the privacy policy must explain data collection, usage, and retention. Developers must give Anthropic links to all applicable privacy policies and make sure those policies are presented to users as required by law.